**Is an earlier advisor call always better? I figured the sooner I remind the executor, the sooner it gets a plan.**

Earlier isn't always better. A nudge, meaning a user message reminding the executor model to use the beta advisor tool, can set off a call before the executor has read the problem or collected context. That premature consult can take the place of a better-timed one.

Measure first: before adding any reminder, find out on which turn your executor normally makes its first advisor call. If it already calls reliably, typically beginning at turn N, set `NUDGE_TURN` (your loop's constant for the assistant turn before which the reminder is inserted) to a value greater than N. An executor that dependably starts consulting at turn 4, for example, needs a `NUDGE_TURN` of at least 5.